Which sandbox folder should an agent use when the application needs to collect what it produces? In Claude Managed Agents (beta), a session's files are listed through the Files API by filtering on `scope_id`, which needs the beta header `managed-agents-2026-04-01`, and listed files can be downloaded. An output shows up shortly after the agent finishes writing it, and its presence in the list means that its upload is complete. The folder that feeds this list with agent-written files is `/mnt/session/outputs/`. Note that on Amazon Bedrock the Files API is not how sessions get files.